Making one predefined agent available both for session threads and for workflow run plans requires listing it twice in Anthropic's Terraform provider. The `anthropic_beta_agent` resource, which manages a Claude Managed Agents agent, keeps a distinct list for each purpose and copies nothing between them. Under `multiagent.multiagent_20261001`, those lists are `subagents.enabled.predefined_agents` and `workflows.enabled.predefined_agents`. Here `writer` stands for a second `anthropic_beta_agent` resource.

```terraform
multiagent = {
  multiagent_20261001 = {
    subagents = {
      enabled = {
        predefined_agents = [{ agent = { id = anthropic_beta_agent.writer.id } }]
      }
    }
    workflows = {
      enabled = {
        predefined_agents = [{ agent = { id = anthropic_beta_agent.writer.id } }]
      }
    }
  }
}
```